**Lowering `limit` when a report page holds too much usage**

A single page of a report in the Claude API's beta Organization API can hold only so much usage. If the page requested exceeds that amount, the call fails with HTTP status 400. Repeating the request with a smaller `limit` value and then paging through the remainder resolves the problem. The error code that calls for this fix is `report_page_too_large`, and its details type is `BetaReportPageTooLargeErrorDetails`.